**People from an unpaired Slack workspace may use Claude under your organization**

Sharing a Slack channel with a workspace that has no paired Claude organization can let that workspace's members use Claude Tag under your organization. Claude marks such a channel with the same message it uses for channels shared among your own organization's workspaces: the notice beginning "This channel is open to more than one Slack workspace". Seeing that notice therefore doesn't establish that every workspace in the channel is paired to your organization.